A network administrator points a Claude Managed Agents (CMA) deployment at a custom API address whose password contains a slash. The program stops before sending anything, and the message does not show the address she typed.

This is a deliberate check in `cma-dispatcher`, the CMA work-queue dispatcher for Kubernetes. Both `serve` and `preflight` refuse an `ANTHROPIC_BASE_URL` that is not a URL with a host, or that has an `@` after a `/`, `?` or `#`. They do so before any request and without printing the value.

A raw slash ends the host: `http://user:123/rest@host` reads as host `user` and port 123. In a user name or password she writes `/` as `%2F`, `?` as `%3F` and `#` as `%23`:

```
http://user:123%2Frest@host
```

After the host, `@` is written `%40`, since `http://host/@tenant` is refused too.